**The `default` profile and `ANTHROPIC_PROFILE` errors in PHP SDK v1**

`default` is the profile that v1 of the Anthropic PHP SDK treats as active unless the `active_config` file names another. Earlier versions loaded no profile at all when that file was absent. The active profile is the last place a client with no credential argument looks. A profile can also be chosen with `ANTHROPIC_PROFILE`. If that profile is missing or invalid, v1 throws where earlier versions skipped it:

```php
$client = new Client(); // throws Anthropic\Core\Exceptions\AnthropicException
```